An internal gateway at a software consultancy forwards traffic from many client projects to the Claude API, and each route carries a short label about data handling. The maintainer needs to know which route the terms for schema-enforced function calls attach to.

Those calls use strict tool use, enabled with `strict: true` on a tool definition. Its zero data retention and HIPAA eligibility terms apply to the `/v1/messages` endpoint, the Messages API. The label for that route should keep both conditions:

- Zero data retention eligibility is qualified. Restrictions apply to Covered Models. Prompts and Claude's outputs are not stored, and only the JSON schema is cached, for up to 24 hours since last use.
- HIPAA eligibility requires that protected health information (PHI) not be included in JSON schema definitions.

`/v1/messages` is the one endpoint listed for these terms.